Elena builds internal tools at a logistics firm on Claude Team. This month she wants to try prompts by hand, process a large pile of shipment notes in bulk, and prototype an agent. She wonders whether the balance included with the plan is tied to one model or one way of calling Claude.

The monthly API credits for Max, Ultra, and Team plans work with any available Claude model on the Claude Platform. Covered usage includes the Claude API (both the Messages API and the Message Batches API), the Playground in the Claude Console, Claude Managed Agents, and the Claude Agent SDK.

So Elena can test prompts in the Playground, send the shipment notes through the Message Batches API, and build her agent with Claude Managed Agents or the Claude Agent SDK, all from one balance. Interactive Claude Code isn't covered.